The Makers Station instructions from Code w/ Claude 2026 end with a fifth step that follows flashing. Once the pre-made projects are on the M5Stack Cardputer, the user explores them on the device. After that, the user returns to Claude Code with three options: iterate on the projects, extend them, or build something new.